`/home/node/.mcp-inspector` is the directory inside the MCP Inspector v2 Docker image that determines whether secrets outlive the container. The Inspector, a developer tool for connecting to Model Context Protocol servers, has no OS keychain to use in a container. When no volume is mounted on that path, it keeps secrets such as OAuth tokens and stdio server `env:` values in memory for the session only, and they disappear when the container exits.